**I distrust abstractions. If I swap my hand-rolled loop for the Claude SDK's tool runner, what actually changes, and does the result differ?**

Anthropic's "Build a tool-using agent" tutorial gives a direct comparison. Its calendar agent appears in Ring 3 with a hand-written loop and in Ring 5 with the tool runner, the SDK abstraction called through `client.beta.messages.tool_runner()` in Python's beta namespace. The Ring 5 version, on `claude-opus-5-6`, gives output identical to Ring 3: it reports an existing 2pm to 3pm meeting and books the planning session for 10am to 11am. The changes are in the code. It has roughly half the lines and no manual loop, and the schema sits beside the implementation, because the `@beta_tool` decorator derives it from the function's signature.